**Q: My calls to claude-opus-4-1-20250805 started failing. Is that model gone, or is something wrong on my end?**

The model is gone. Anthropic announced on Aug 5, 2026 that Claude Opus 4.1 is retired, and `claude-opus-4-1-20250805` is the model ID, the string a request uses to select a model, that pointed to it. Requests to that ID on the Claude API now return an error. The error is the expected result of the retirement, so an application that still names Claude Opus 4.1 needs a different model ID to get responses. Anthropic's recommended replacement in that announcement was Claude Opus 5.